**Side by side: two EFS customers through the same quarter**

Northgate and Solano both get Enterprise Frontier Safeguards (EFS) through the same platform. The platform holds Northgate's bucket, and Solano holds its own.

**A new eligibility list comes out, and Solano is no longer on it.** Solano was eligible when the platform first served it with EFS, so it stays eligible unless Anthropic tells the platform otherwise. The new version matters for customers that the platform hasn't marked yet, which is why it checks for new versions.

**Each company has a Safety Case.** The platform's team reviews Northgate's, because it holds that bucket. Solano reviews its own, and the platform can't respond to it. Even so, both companies bring Safety Case questions to the platform, which remains their contact. The Enterprise Frontier Safeguards FAQ doesn't cover either of them, as it leaves out companies that get EFS through a platform.

**Northgate asks to see its case.** The case names Northgate's user profile, yet it can list other customers' messages as well. The team finds each message's customer in its log of message IDs and shows only the messages sent with Northgate's user profile.

**The scheduled status check flags both.** Northgate's `programs.efs.status` (C#, Go: `Programs.Efs.Status`) reads `rejected`, so its traffic moves off EFS. For Solano, a feature that the platform relies on reads `inactive` although the platform never removed the eligibility mark, so the team asks its Anthropic account team. Had either company been getting zero data retention (ZDR) instead of EFS, the rules for stopping ZDR would have replaced both responses.